Over a week of testing, Mei, a QA engineer at an events company, collected a folder of saved Zoom notifications as JSON files. Now a developer has changed the handling code, and she needs to push one of those saved messages through it again.

The Zoom plugin for Claude, a partner-built plugin in Anthropic's knowledge-work-plugins repository, shows a function for this in its testing and development guide. `replayWebhook(filename)` replays a saved webhook, meaning an event payload Zoom once posted to the app:

```javascript
const fs = require('fs');

async function replayWebhook(filename) {
  const payload = JSON.parse(fs.readFileSync(filename));
  await processWebhook(payload);
}
```

It reads the file with `fs.readFileSync`, turns the contents back into an object with `JSON.parse`, and awaits `processWebhook(payload)`, the function that handles the event. Mei passes the path of a saved file, and the new code receives the payload that was captured earlier.